Tool calls restrict where keep-tail compaction (Claude API, beta) may divide a conversation into older messages to summarize and recent messages to keep. A tool call and its result have to land on the same side of the cut, either both summarized or both kept, so that no call is left open. The API enforces this on the summarized side: when the messages sent for compaction finish with an `assistant` turn whose tool call has no result yet, the compaction request is rejected.